Server-side fallback, the beta Messages API feature that retries a refused request on another model, supports ten Claude models: Claude Fable 5.2, Claude Mythos 5.2, Claude Fable 5.1, Claude Mythos 5.1, Claude Fable 5, Claude Opus 5.6, Claude Opus 5.5, Claude Opus 5, Claude Sonnet 5.6 and Claude Sonnet 5.5. The list applies to the Claude API and to Claude Models on Google Cloud (Anthropic managed). For an unlisted model, use client-side fallback.